# Same status, different cause: 401, 403 and 404 in MCP tunnel setup

The setup component of an MCP tunnel in Claude Enterprise reports an HTTP status when it fails while registering a certificate. Three statuses split into branches, so the number alone doesn't settle the fix.

**401 splits on the network path.** A forward proxy between the install and Anthropic may strip the `anthropic-beta` header, and in that case the proxy must be made to pass it. Otherwise the setup token is at fault: it has stopped being valid, or it is some other credential, for example a connect token or a Developer API key. Setup is then run with a new token, the same remedy as for `it has no credential`.

**403 splits three ways on its message.** `Permission denied` calls for a new token, and its causes are a different API key having been stored, or a plan or compliance configuration that rules out tunnels. `Tunnel management API is not enabled` is for the Anthropic account team. All remaining messages call for checking each restriction the organization uses, since another token won't help. The fixes for `HTTP 403 Forbidden` cover the IP allowlist and Tenant Restrictions.

**404 splits two ways.** With `Tunnel not found`, the tunnel's page in claude.ai is the reference. A differing tunnel ID gets corrected, while a matching one shows that the setup token belongs to another tunnel and must be replaced. With any other message, confirm that the images passed release verification and that any forward proxy passes `anthropic-beta`.

A similar comparison resolves `Each tunnel has its own domain`, this time on both ID and domain. If neither differs from the page, the wrong value is one that setup stored, and it needs correcting.